**Troubleshooting a Claude coding agent that acts too often or too rarely**

**The agent calls a tool or skill when it isn't needed (Claude Opus 4.5, Claude Opus 4.6).**
*Likely cause:* the system prompt was tuned against undertriggering, meaning an earlier model used the tool too seldom. Both of these models are more responsive to the system prompt than their predecessors, so the same emphasis can tip into overtriggering.
*Fix:* tone down aggressive language. Rewrite "CRITICAL: You MUST use this tool when..." as "Use this tool when...".

**The agent starts implementing when the user wanted advice.**
*Fix:* steer it toward a more hesitant default with a prompt like this one:

```text
<do_not_act_before_instructions>
Do not jump into implementation or change files unless clearly instructed to make
changes. When the user's intent is ambiguous, default to providing information, doing
research, and providing recommendations rather than taking action. Only proceed with
edits, modifications, or implementations when the user explicitly requests them.
</do_not_act_before_instructions>
```

**The agent lists ideas but edits nothing.**
*Likely cause:* the request asked for ideas. Current Claude models, including Claude 4.6 and later models, are trained for precise instruction following, so a message built around "can you suggest some changes" sometimes yields suggestions only, whatever the user had in mind.
*Fix:* word the request as a direct instruction, and point Claude explicitly to the tool it should use. "Make these edits to the authentication flow." and "Change this function to improve its performance." both lead Claude to apply the changes.